**Output contract of a Claude Desktop on 3P credential helper**

A credential helper, the executable that gives Claude Desktop on 3P its inference token, must finish with exit code `0`. Its stdout has to hold exactly one of two things: a single bare token, or a JSON object. With a bare token, the entire trimmed stdout is used as the bearer token. Banners, prompts and log lines must not be mixed in. Whatever goes to stderr is logged for diagnostics and otherwise ignored.